An office scanner at a surveying company drops each finished site report into a folder as a PDF. The company's Rust desktop helper should pick up a report from there and make it available to Claude.

Because the document already lives on disk, the right starting point is `Upload::from_path` in the Anthropic Rust SDK. It builds an upload for the Files API, the part of the Claude API that accepts a file and returns an ID for it. The `Upload` type is imported with `use anthropic::Upload;`. `from_path` is awaited and can fail, so `.await?` comes first and the media type is chained afterwards:

```rust
use anthropic::Upload;

let upload = Upload::from_path("report.pdf").await?.content_type("application/pdf");
let file = client.files().upload(upload).await?;
```

The first statement prepares the upload, and the second sends it through `client.files()`, with no beta header.